A support engineer wants the issues her team reported to be attached to an upcoming release in TestDino. She pastes them into the chat as one line separated by commas and asks Claude to link them.

The relevant field in the TestDino release tools is `linkedIssues`, and the testdino-releases skill in the TestDino plugin states a firm rule about its format: it must be sent as a JSON array for create and update operations. A JSON array is a list of values enclosed in square brackets, so her comma-separated line has to be turned into such a list before it is sent. The rule covers both `create_release`, when the issues are linked as a release is made, and `update_release`, when they are set on a release that already exists.